Writing one fixed prompt for each Claude model in a route looks stable, yet it can invalidate thinking blocks. A block minted under one model's `system` and `tools` may be read by a second model that was sent different ones, and if both models run the check, that counts as a break. Share a single `system` and `tools` between such a pair; a model outside that relationship may have its own unchanging set. The mechanism at work is the Claude API's preserved-thinking prefix check.